Tightening token validation seemed like a good companion task for upgrade week at a drone-mapping firm. The developer wants the imagery API to reject agent tokens that lack a "not before" time and to cap how long a token is accepted. The firm is moving self-hosted Claude Managed Agents up from 0.17.0 and may still roll back.

Both ideas need care when upgrading from 0.17.0 or earlier. The old release doesn't send an `nbf` claim, so making it mandatory would fail tokens issued after a rollback. The imagery API should leave `nbf` optional until a rollback is ruled out.

The new release does add `nbf`, set to 15 seconds before `iat`. For the lifetime cap, the API should therefore measure from `iat` rather than from `nbf`.